`commonHandler` is the name around which bridge command routing is organized in the Zoom Virtual Agent Android samples. The bridge connects JavaScript with the native Android layer, and the routing of commands over it centers on `commonHandler` JSON payloads. This description comes from the Android reference map in the virtual-agent skill of the Zoom plugin, a partner-built Claude plugin in Anthropic's knowledge-work-plugins repository, which lists it as a pattern observed in the samples.